**The `{"type": "stopped"}` run result**

`{"type": "stopped"}` is the `result` (`Result` in C# and Go) of a workflow run that was stopped in Claude Managed Agents (beta). A workflow run executes a multi-agent program written by the agent, and you stop one by asking the agent in a `user.message`. That message returns 400 while the session is `idle` with `budget_reached`, and it keeps doing so until you raise or remove the budget. With the Python SDK:

```python
client.beta.sessions.events.send(
    session_id,
    events=[
        {
            "type": "user.message",
            "content": [{"type": "text", "text": "Stop all of your workflow runs."}],
        },
    ],
)
```